**An inbox nobody reads**

Greta is submitting her nonprofit's Claude plugin for volunteer rosters. Near the end of the form she notices a contact address that belongs to a shared mailbox the staff stopped checking months ago.

That field matters. The **Compliance** step of a plugin submission to Anthropic's directory, in the developer portal at claude.ai/directory/manage, has two tasks. First, the developer checks that the contact email is an address where Anthropic can reach them about the submission, so Greta needs it to be a mailbox that someone reads. Second, the developer selects all four acknowledgements. With both done, Greta moves on to **Review and submit**, the last step before **Submit for review**.